**Q: I'm a 1L with almost no free time this week. A classmate told me the claude-for-legal law-student plugin has a two-minute setup option. Is that true, and what would I be giving up?**

Your classmate is right. The plugin's `cold-start-interview` skill, in Anthropic's anthropics/claude-for-legal repository, offers a quick setup and a full one. The 2-minute version records your year in school (1L, 2L, 3L or bar prep), your current classes and your bar exam date if you have one.

The 15-minute full version adds five things: your learning style default (drill-me vs. explain-to-me), your weak areas, past materials such as outlines, graded essays and old exams, professor exam history taken from your uploads, and flashcard subjects. You can upgrade to the full interview at any time.